**Q: Surely Claude can add days to a date without help? Writing a tool for that in my Claude API app looks like overkill.**

It isn't overkill when your app depends on the date being right. The Claude Academy course "Building with the Claude API" states that Claude isn't perfect with date and time addition, and it says this of Claude in general without naming a model version. For that reason, the course's Python reminder system gives Claude a tool called `add_duration_to_datetime`, a function that performs the calculation in code. Asked for a reminder 177 days after January 1, 2050, Claude in the course's example run calls that tool and receives "Monday, June 27, 2050 12:00:00 AM" as the result. An application that calculates dates can give Claude a similar tool.